Rosa, who reviews code for a backend team, finds a policy violation in an endpoint file even though the team's automatic after-edit check should have flagged it. Looking back through the session, she sees that the file was rewritten by a shell command.

That is a known limit of this kind of Claude Code hook. A hook is a command that runs on matching actions, and her team's is registered for `PostToolUse` with this matcher:

```json
"matcher": "Edit|Write"
```

An `Edit|Write` hook does not fire when a shell command rewrites the file, so the policy script never ran. The remedy is to run the same script, such as `scripts/check-endpoints.sh`, as a required check on every pull request too. The hook catches a violation at the edit, and the pull request check catches anything that reached the branch another way.